**Q: I finished closing March through June last week and I really don't want to sit through it again. Won't the tax-prep skill in Anthropic's small-business plugin re-close everything?**

It shouldn't, because the skill tells Claude to verify before re-closing. A month counts as closed when it is reconciled, has no open flagged items and has its packet produced. For those months, Claude only confirms that the reconciliation stands and that nothing was posted after the close, then says so in one line. Months that are not closed get the close through `month-end-prep`, whose own Step 6 sign-off gate still holds. In a partially closed period, only the open months are closed and the rest are verified.